**Why a valid `slir_` ID can return 404 in the Claude Enterprise Admin API**

Once a person leaves the organization, their spend limit increase request can no longer be fetched, so a lookup by its `slir_` ID answers 404, the same status given when the organization has no such request. For a current member's request, the lookup returns one SpendLimitIncreaseRequest object. The call is `GET /v1/organizations/spend_limit_increase_requests/{spend_limit_increase_request_id}`, authorized by an Admin API key holding `read:spend_limits`. Access is through a public beta limited to Enterprise plans that have usage credits enabled.